Zero data retention (ZDR) does not cover Claude Managed Agents, a beta feature whose status is "not eligible". The single exception is self-hosted Managed Agents under Legacy ZDR. The applicable endpoints are `/v1/agents`, `/v1/sessions` and `/v1/environments`. Sessions in Managed Agents are stateful resources, and a session's transcript persists until you delete it.